**What goes in the JSON body when setting a Claude plugin's installation setting, and what values are allowed?**

Set Plugin Installation Setting, the Claude Enterprise Plugins API endpoint at `POST /v1/organizations/plugins/{plugin_id}/installation_settings/{target}`, takes the body parameter `installation_preference`. It names the installation setting that the target (the whole organization or one RBAC Group) should hold for that Plugin. Its type is `BetaPluginInstallationPreference`, and it accepts exactly four string values: `required`, `auto_install`, `available` and `not_available`. A body that sets the Plugin to `auto_install` looks like this:

```json
{
  "installation_preference": "auto_install"
}
```